# Design note: asking for contact details and an API key from an MCP server

A Model Context Protocol (MCP) server needs two things from its user: contact information and an API key. Under specification 2026-07-28, `elicitation/create` is the request that obtains user input through the client, and this design uses it twice, once in each mode.

**Contact information goes through a form.** `ElicitRequestFormParams` covers non-sensitive information shown as a form in the client.

```json
{
  "mode": "form",
  "message": "Please provide your contact information",
  "requestedSchema": {
    "type": "object",
    "properties": {
      "name": {"type": "string", "description": "Your full name"},
      "email": {"type": "string", "format": "email", "description": "Your email address"},
      "age": {"type": "number", "minimum": 18, "description": "Your age"}
    },
    "required": ["name", "email"]
  }
}
```

The three properties sit side by side instead of inside a `contact` object, because `requestedSchema` accepts only top-level properties. It is a restricted subset of JSON Schema made of `type: "object"`, a `properties` map, and optionally `required` and `$schema`. Leaving `age` out of `required` lets the user skip it.

**The API key goes through a URL.** A key is sensitive data, so it does not belong as a fourth property in the form. `ElicitRequestURLParams` gives the user an address to navigate to:

```json
{
  "mode": "url",
  "url": "https://mcp.example.com/ui/set_api_key",
  "message": "Please provide your API key to continue."
}
```

These URL parameters carry no `requestedSchema`, since the type consists only of `mode`, `message` and `url`. A request's parameters are either `ElicitRequestFormParams` or `ElicitRequestURLParams`, so the two needs take separate requests.